**Which Tool Name to Look For: Taxonomy, Lexicon and Data Quality in the Mixpanel Connector**

The Mixpanel connector for Claude supports analysis, namely segmentation, funnel and retention analyses and the analysis of session replays. It also supports three kinds of upkeep: exploring an event taxonomy (how events are named and organized), managing Lexicon metadata and resolving data quality issues. This guide covers the 13 tools, or named operations, that deal with projects, events, properties, tags, issues and Lexicon.

**If the subject is projects,** there is a single tool, Get-Projects.

**If the subject is events,** three names apply. Get-Events and Get-Event-Details are the two Get tools, and Edit-Event is the one editing tool.

**If the subject is properties,** the pattern repeats with two Get tools and one Edit tool. Get-Property-Names refers to names, Get-Property-Values refers to values, and Edit-Property completes the set.

**If the subject is tags,** each of three actions has its own tool: Create-Tag, Rename-Tag and Delete-Tag.

**If the subject is issues,** the connector offers a pair, Get-Issues and Dismiss-Issues.

**If the subject is Lexicon,** the one tool with that word in its name is Get-Lexicon-URL.

Seven of these 13 tools belong to projects, events and properties, and the other six belong to tags, issues and Lexicon. Spelling matters when matching names: Get-Events, Get-Projects, Get-Issues and Dismiss-Issues end in a plural, whereas Edit-Event, Edit-Property and all three tag tools end in a singular.